One codebase lets Claude fill in warehouse intake forms by looking at the screen and clicking. After the move to Claude Fable 5.2, the copy deployed on Amazon Bedrock keeps working, while the Microsoft Foundry copy fails with a 400 error.

Both copies declare the earlier computer use tool, a `tools` entry of type `computer_20251124`. Claude Fable 5.2 and Claude Mythos 5.2 accept that entry only on Amazon Bedrock, where the InvokeModel API needs `computer-use-2025-11-24` in the `anthropic_beta` array of the request body. Every other platform returns a 400 error for it.

For the Foundry deployment, the developer declares the `computer_toolset_20260801` toolset in its place, drops the beta header, and sends the entry with no `name` and no display dimensions. Swapping the declaration is only part of the job: the agent loop, the code that carries out the model's actions, also has to be updated for the toolset.